**Q: The fix PR that the crew opened has no checks at all, just "Action required". Broken?**

Nothing is broken. A pull request opened with the GitHub Actions token gets a workflow run that waits as "Action required", with no jobs, until someone approves it. The stacked pull request in which the pull request review crew (`pr-review-crew` in anthropics/claude-quickstarts) offers its fixes is opened with that token, so it starts out showing no checks.

A person can get the checks going in any of three ways: approve the waiting run, push to the stacked pull request, or close it and reopen it. Keep in mind that the crew rewrites that branch, `review-crew/pr-N`, on each run.